**Q: My understanding is that the PlanetScale connector for Claude just runs SQL against one database and can't see anything else in my account. Correct?**

No, its reach is wider than queries. The Claude marketplace listing for the PlanetScale connector names five things in a user's PlanetScale account that it gives access to: organizations, databases, branches, schema, and Insights data. Each one has matching tools. `planetscale_list_organizations` covers organizations, `planetscale_list_databases` covers databases, `planetscale_list_branches` covers branches, `planetscale_get_branch_schema` covers schema, and `planetscale_get_insights` covers Insights data. Running queries is part of the connector too, through `planetscale_execute_read_query` and `planetscale_execute_write_query`, but those are two of its 15 tools. The listing describes the access as authenticated and as applying to Postgres and MySQL databases.